The `quickdesign` skill in anthropics/claude-plugins-community lists five kinds of request that should trigger it. They are talking-avatar or UGC (creator-style) videos, multi-segment promos or explainers, image edits and generation, video upscale from 720p/1080p to 1080p/4K, and bulk or batch creative production. Image work covers angle changes, state changes, products on a white background, lifestyle composites, brand-kit-styled creatives and multi-product reference composition. The skill says not to use it for pure text generation, code edits or search, which have their own tools.